**Secret references and refusing organization secrets**

A secret reference keeps a secret on the side of the self-hosted Agent Proxy, the proxy that runs in your network for Claude Code sessions. A separate setting makes the proxy refuse secrets that come from your organization's settings. That setting affects what the proxy accepts, not what Anthropic holds: anything you save in your organization's settings is still stored by Anthropic while the setting is on.